**Besides thumbnails and ad sets, what else does ZSky do?**

ZSky's listing on the Claude marketplace names five more jobs. The plugin can place your product cutout on a backdrop, and it also handles exact sizes, file conversion, contact sheets and a reusable brand kit. These sit alongside the YouTube thumbnails or covers and the matched ad sets that the listing mentions first. All of them are finishing tasks done in Claude on images you already have, so the product cutout is a file you supply, and the listing says the plugin generates no images of its own.